A bookkeeping app written in Go asks Claude to total a month of expenses by running code. The developer can see that work happened, yet has no tidy way to tell the command apart from its output. With code execution on Claude Platform, where Claude runs code on the server side, the response holds several kinds of content block. The Anthropic Go SDK separates them with a type switch on `block.AsAny().(type)` inside a loop over `response.Content`. Three cases matter: `anthropic.ServerToolUseBlock` for the call Claude made, and `anthropic.BashCodeExecutionToolResultBlock` and `anthropic.CodeExecutionToolResultBlock` for the two forms that a result can take.

```go
for _, block := range response.Content {
    switch b := block.AsAny().(type) {
    case anthropic.ServerToolUseBlock:
        fmt.Println("tool:", b.Name)
    case anthropic.BashCodeExecutionToolResultBlock:
        fmt.Println("bash result:", b.Content.Type)
    case anthropic.CodeExecutionToolResultBlock:
        fmt.Println("code result:", b.Content.Type)
    }
}
```

Both result blocks carry a `Content` union, so check `b.Content.Type` before reading other fields.